The `start` and `end` arguments of the style methods on `IChatMsgInfoBuilder`, the Zoom Meeting SDK's chat message builder, are 0-indexed and count characters rather than bytes. The first character of the message is therefore position 0. The partner-built Zoom plugin's Windows chat example flags position indexing as a common pitfall. In its link sample, "this website" occupies positions 10-21 and the call passes 10 and 22.

```cpp
const wchar_t* content = L"Check out this website for more info";
builder->SetContent(content);
// Apply link to "this website" (positions 10-21)
builder->SetInsertLink(linkAttrs, 10, 22);
```